`engagementId` is the identifier by which the Zoom plugin's Contact Center iOS preflight runbook advises tracking state in a Zoom Contact Center integration. Its wording is "Track state by `engagementId`; do not assume single engagement forever." The same step, on event and state handling, says that service and channel state should stay isolated for each active engagement, and that context-switch events should be handled without losing draft or chat workflow state.